**My MCP request went quiet: no more progress notifications, but the connection is fine. Can transport retries tell me whether the work is still running?**

They can't. SEP-1686, the Model Context Protocol tasks proposal created 2025-10-20, called out this exact gap. A transport-level retry can confirm that the connection is alive, yet it has no answer to whether one specific request is still executing. Once progress notifications stop, the client sees the same silence in two different situations: the server is busy with expensive work, or the request was lost.

The authors considered that visibility critical when users need confidence that their work is progressing, and it was a reason for proposing tasks, whose state can be queried by task ID. The proposal is now historical, so use the current MCP specification for requirements.